**Two critical issues caught before 1,448 files**

Two critical issues were found in the Bun Zig-to-Rust migration before the work fanned out across all 1,448 files. Jarred Sumner found them by comparing translations: an agent following the rulebook handled three files, an agent told to work "like a senior Rust engineer" handled three files, and a further agent turned the diff into new translation rules. Anthropic's July 16, 2026 article on migrations with Claude Code calls this mini-migration a "shakedown cruise" and makes it step 2 of six, stress-testing the rules.